Registering a domain, renewing it or transferring it can be done from an AI assistant, and so can managing its DNS and DNSSEC records or retrieving its SSL bundle. Nameservers, glue records, URL forwarding and domain contacts can be configured from the assistant too. These abilities come from the official Porkbun MCP server, the Porkbun plugin in the Claude marketplace.